An IT administrator, Deshawn, stores his team's backups as tar files, and he wonders whether he can ask for an Artifact version packaged that way by adding a format option to the download URL.

The Compliance API endpoint Download Code Artifact Version Content offers a narrower choice. It has exactly one query parameter, `multi_file_format`, an optional string whose only value is `zip`. Deshawn can therefore leave the parameter off or set it to `zip`; tar is not among its values, so any repackaging happens on his side afterward.

```
GET /v1/compliance/apps/code/artifacts/{artifact_id}/versions/{version_id}?multi_file_format=zip
```

Adding the parameter requests an archive for versions that cannot be returned as a single file. It does not guarantee one: other versions can still arrive as a single file, and a Claude Doc's or a Claude Sheet's version is never delivered as a ZIP.